Wolfram has a listing in the Claude Marketplace at claude.com/marketplace, where it appears under the tagline "Inject precise, real-time computation and knowledge". What the listing offers is the Wolfram MCP Server, and the page carries an "Add to Claude" link for adding that server to Claude. The full address of the listing is claude.com/marketplace/plugins/wolfram.